Release 0.1.0 of the `anthropic` crate marks the start of Anthropic's official Rust SDK for the Claude API. The same crate name also has earlier 0.0.x releases, and those belong to a community crate whose interface is different. The official SDK carries beta status. In practice, a minor release such as the step from 0.1 to 0.2 is allowed to change the interface, so code written against one minor version may need edits on the next.